How Zed and ClickHouse operate real agentic workloads on Claude Sonnet 5, in production and at scale, is the subject of a webinar that Anthropic offers on demand. Neel Chotai speaks for Zed and Ryadh Dahimene for ClickHouse, alongside Musa Mohannad, a member of Anthropic's Technical Staff. The session's title is "Production-Grade Agents on Claude Sonnet 5: Live with Zed and ClickHouse".